**Troubleshooting two silent failures in the pod-per-session deployment**

Both cases below concern the Kubernetes tier of the Claude Agent SDK hosting cookbook (anthropics/claude-cookbooks), in which a gateway spawns one agent pod per session and a NetworkPolicy confines those pods to an egress proxy.

**Case 1: agent pods may be reaching the internet.** Test from inside a pod. Python's socket module stands in for curl, which the slim agent image lacks.

```bash
AGENT_POD=$(kubectl -n claude-agent get pods -l role=agent \
  -o jsonpath='{.items[0].metadata.name}')
kubectl -n claude-agent exec "$AGENT_POD" -- python3 -c \
  "import socket; socket.setdefaulttimeout(5); socket.create_connection(('example.com',443)); print('REACHED — policy NOT enforcing')"
```

- A non-zero exit with `OSError: [Errno 101] Network is unreachable`, or with a timeout, is the healthy result. On the quickstart cluster it occurs because Calico drops routes to anything other than the egress proxy.
- Output of `REACHED — policy NOT enforcing` means the lockdown is not in effect. Look at the CNI, the cluster's network plugin. The lockdown depends on one that enforces `NetworkPolicy`: Cilium, Calico, GKE Dataplane V2, or EKS with the VPC CNI policy add-on. A CNI that ignores the policy lets agent pods out to the internet.

The blocked connection is half of the evidence. The other half, the positive control, is a curl to the gateway that returns model output, which proves that the egress-proxy path is open.

**Case 2: agent pods still use the old registry after `$REG` changed.** Running the `sed` substitution over the manifests again does not repoint agent pods. The gateway reads `AGENT_IMAGE` from the `agent-config` ConfigMap when it spawns them, so that ConfigMap must be recreated with the new registry value.